The Pydantic AI plugin in the Claude marketplace offers three kinds of guidance, according to its listing: up-to-date patterns, decision trees and common gotchas, meaning frequent pitfalls. The listing says this material covers five areas of Pydantic AI development, namely agents, tools, structured output, streaming and multi-agent apps. These descriptions come from the plugin's page on claude.com.